Sam leads a security operations team at a retailer and wants coding-assistant activity to appear in the same system where analysts review other security logs. That system is a SIEM, and Claude Code can export its events there over OTLP, the OpenTelemetry export protocol. Sam points the `OTEL_EXPORTER_OTLP_LOGS_ENDPOINT` variable at one of two targets: the SIEM's own OTLP receiver, or an OpenTelemetry Collector that forwards to the SIEM's native ingest API.

He first has to check for one exception. Sessions that export to the Enterprise Admin Console's collector skip this setup, and their events are forwarded to the SIEM from that collector. On Claude Code v2.1.331 or later, `/status` shows a **Telemetry** row only for terminal sessions that get their collector from the console.